Noor is on call for infrastructure. She wants a page when her organization's external key or external storage fails, and a follow-up message when the key is working again, so she can close the incident.

A Claude API organization webhook endpoint can deliver these events. The `enabled_events` field accepts seven event types in total, among them `external_key.failed`, `external_key.recovered` and `external_storage.failed`. Noor sets them through `POST /v1/organizations/webhooks/{webhook_endpoint_id}`:

```json
{"enabled_events": ["external_key.failed", "external_key.recovered", "external_storage.failed"]}
```

This list replaces whatever the endpoint subscribed to before, so any other types she still wants have to be included too. The feature is in beta: the request needs `anthropic-beta: webhooks-2026-10-07`, and Anthropic must have turned it on for her organization.